**When did access to the Claude Science desktop app end? Same date for everyone?**

No, there were two dates. Access to the Claude Science desktop app ended on December 16, 2026, and for Enterprise it ended on January 8, 2027. The desktop app here means the separate, standalone app that ran on your computer or on a Linux server, including the version started with the `claude-science` command. These dates are not about the current Claude Science, which is part of Claude and is opened in a chat on web, desktop, or mobile. They are also not about the Claude desktop app, a different app for using Claude on your computer.